Help desk tickets at an engineering firm show a pattern: on some Windows PCs, Claude can't run a shell command or produce a Word file, although identical hardware down the hall can. Technician Rafael finds that the affected PCs got Claude Desktop on third-party (3P) from the older `.exe` installer.

The legacy `.exe` install leaves out the virtual machine that Claude Desktop runs on the device for tasks. What users see depends on the version. Before Claude Desktop 20.10192.0, a device with that install can't run tasks at all. In 20.10192.0 or later, tasks run, but Claude can't run shell commands or create Word, Excel, PowerPoint or PDF files, and writes Markdown, HTML or CSV files instead.

To let Claude run shell commands in tasks on Windows, Rafael moves those PCs to the `.msix` package and uses `.msix` for new installs.